A 400 error from the Claude Messages API after inserting a system instruction behind an ordinary assistant reply comes from a placement rule. The only `assistant` turn that a content-carrying system entry may directly follow is one whose ending is a server tool result. Otherwise the entry has to come right after a `user` turn, and a user turn holding `tool_result` blocks counts. The rule covers mid-conversation system messages, the `role: "system"` entries in `messages` on models that support them, whenever they hold `text`, `tool_addition`, or `tool_removal` blocks.